**Q: I declared `amount` and `period_to_date_spend` as numeric fields in my model for spend limit increase requests. Money is a number, right?**

Not in the JSON that Anthropic shows for the Claude API's beta Get Spend Limit Increase Request endpoint. Inside the example's `spend_summary` object, both monetary values are quoted strings:

```json
{
  "amount": "50000",
  "currency": "USD",
  "period_to_date_spend": "12050.5"
}
```

Read the two fields as strings and convert them in your own code if you need arithmetic. The sample `period_to_date_spend`, `"12050.5"`, has a fractional part, so an integer conversion would not hold it. The `currency` field beside them is the string `"USD"` in the example.